The case-brief skill in the law-student plugin of anthropics/claude-for-legal starts by loading a configuration file before it does any briefing work:

```
~/.claude/plugins/config/claude-for-legal/law-student/CLAUDE.md
```

From that file it takes the student's outline and brief preferences, meaning format and depth, along with the student's learning style. The later steps of the skill then apply the briefing workflow and use the student's format.